**One package for account research and a CRM connection**

A sales team in a Claude Enterprise organization may need Claude to follow account-research instructions and also reach a CRM system. Both can ship together, because a single package can mix skills, commands, agents, hooks, MCP servers and CLIs in any combination. The Plugins API calls that package a plugin and lists its parts under `components`:

```json
"components": [
  {
    "type": "skill",
    "name": "account-research",
    "description": "Researches a customer account before a call."
  },
  { "type": "mcp_server", "name": "crm", "description": null }
]
```

No two plugins in the same marketplace (the container that holds plugins) share a name.